atlasFindings is a plugin listed on the Claude marketplace at claude.com/marketplace/plugins/atlasfindings. Its listing sums it up as "Search, investigate, and act on Atlas data." In practice, that means a user who adds atlasFindings to Claude can investigate findings, query assets and act on tickets across their eSentire Atlas environment.